**Allow "Always allow" for connector tools (Claude Cowork organization setting)**

Allow "Always allow" for connector tools is a separate organization setting for Claude Cowork that gates write-capable connector tools. It is off by default. Custom role grants on Claude Enterprise plans can't override it. Even when the organization-wide tool policy and every role grant are set to "Always allow," members approve write-capable connector tools per task in Cowork until the setting is turned on.